Claude Code was under exploration at the insurer AIG as a tool for its software engineers, according to Anthropic's case study "Reinventing commercial underwriting." Access would be deployed through Claude Enterprise, together with the governance controls that a regulated insurer requires. The case study presents this as something AIG was exploring, not as a completed rollout.